**Q: We use Claude Platform on AWS. I figured I'd set workspace rate limits with the same `api.anthropic.com` URL and bearer token. Right?**

The host and authentication differ. On Claude Platform on AWS, the Set Workspace Rate Limits endpoint uses a regional host, curl's `--aws-sigv4` option with AWS credentials, and two extra headers:

```bash
curl https://aws-external-anthropic.$AWS_REGION.api.aws/v1/organizations/workspaces/$WORKSPACE_ID/rate_limits/$RATE_LIMIT_ID \
    -H 'Content-Type: application/json' \
    -H 'anthropic-version: 2026-10-21' \
    --aws-sigv4 "aws:amz:$AWS_REGION:aws-external-anthropic" \
    --user "$AWS_ACCESS_KEY_ID:$AWS_SECRET_ACCESS_KEY" \
    -H "x-amz-security-token: $AWS_SESSION_TOKEN" \
    -H "anthropic-workspace-id: $ANTHROPIC_AWS_WORKSPACE_ID" \
    -d '{"limits": [{"type": "fast_itpmca", "value": 0}]}'
```

The access key ID and secret go in `--user`, the session token goes in `x-amz-security-token`, and `anthropic-workspace-id` carries `$ANTHROPIC_AWS_WORKSPACE_ID`. The path and the `limits` body match the Claude API call: an integer `value` sets an override and `null` clears it.